**Q: I never touch earlier messages in my chat loop, so deploying new tools to my MCP server mid-conversation can't break Claude requests, right?**

A: It can. With the MCP connector, the beta Messages API feature that lets Claude call tools on a remote MCP server, a change to the server's tools counts as an edit to the conversation history on Claude Opus 5.6, Claude Sonnet 5.6, Claude Fable 5.2 and Claude Mythos 5.2. The next request in that conversation can return a 400, even though your code left the messages alone.

Multi-turn code should therefore pin the tool list. On the Claude API and Claude Models on Google Cloud (Anthropic managed), send beta `mcp-client-2026-09-15` on every request and return each assistant message unchanged, including its `mcp_tool_listing` blocks.